A newly chosen Lead of the Model Context Protocol (MCP) Governance Working Group has a short to-do list: move next month's meeting, reorder the proposals waiting for discussion, and repair a dead link in a governance page. Out of caution, he drafts a message asking Core Maintainers to approve all three.

He doesn't need to send it. Under the group's charter, WG Leads decide four kinds of things autonomously:

- meeting logistics and scheduling
- the WG roadmap and review-queue submissions
- proposal prioritisation within the WG
- editorial revisions to existing governance docs, such as typos, clarifications and link fixes

Only the last carries an extra condition: editorial revisions need a documented rationale. He can reschedule and reprioritise directly, and he should write down why he is changing the link. Pages owned outside the group are an exception, because there the owner decides.